Ingrid handles internal tools at an architecture firm. She is trying to save something new in Claude Tag through its beta API, has checked her request for typos twice, and still gets HTTP 403. She wants to know what is blocking her.

The response carries the error code `compliance_configuration_restricted`. The Claude Tag API returns it when the organization's compliance configuration does not let Claude Tag store anything new. The restriction covers new storage in general, so the explanation is not a particular field in her request. The details object, `BetaComplianceConfigurationRestrictedErrorDetails`, holds just the code:

```json
{"error_code": "compliance_configuration_restricted"}
```

Several Claude Tag errors use status 403, among them `api_key_scope_missing` and `claude_tag_writes_not_enabled`, so the code is what distinguishes this one. Ingrid stops editing the request and looks into her organization's compliance configuration.